An operations engineer built a bot that has Claude inspect server log files. She set a 10,000-character limit in the tool configuration, then noticed that her handler was still sending whole logs back in every reply.

The missing piece is in her handler. On Claude Platform, the text editor tool (`str_replace_based_edit_tool`) is client-side, so her application runs the `view` command that reads a file. When `max_characters` appears in the tool configuration, that same application is responsible for cutting the file contents to the stated length. With `"max_characters": 10000`, her code should read the log, truncate it to 10,000 characters, and only then place it in the `tool_result` content block of the next `user` message. The parameter works with `text_editor_20250728` and later versions of the tool only.